**How do I check that Zoom can actually reach the S3 bucket I set up for Video SDK recordings?**

Use the built-in verify action. With Zoom Video SDK BYOS (Bring Your Own Storage), the feature that saves cloud recordings straight to your Amazon S3 bucket, you click **Manage Storage**, then click the **ellipsis** and choose **Verify**. The BYOS guide in the partner-built Zoom plugin of Anthropic's knowledge-work-plugins repository lists this under troubleshooting and says the check tests three things: the region, the bucket, and the credentials. **Manage Storage** is the same control in the Zoom developer account web portal that you used when adding the storage location.